**Our rent rolls come as Excel files and some T12s arrive as CSV exports. I assumed CREparser Deal Review only handles PDFs. Is that right?**

No. For rent rolls and T12 operating statements, CREparser Deal Review accepts PDF, Excel or CSV, so both of your formats are covered. The connector, listed in the Claude marketplace, is described as reading the documents behind a commercial real estate deal. Besides rent rolls and T12s, those documents include offering memoranda, loan agreements and leases. The three-format note in its listing is attached to rent rolls and T12 statements specifically.